Three outcomes can follow a re-upload made to finish registering a plugin's skills through the Claude Plugins API. Success means carrying on with whichever version the new response returns. A repeat failure that the server considers temporary allows another try after `retry-after`, within a cap you choose, as versions pile up with each attempt. The remaining case ends the uploads and goes to support along with the `request_id`. When `registration_pending` comes back again, the `x-should-retry` header separates the last two: `true` for retry, `false` for stop.